**`414` from the Claude for Government Compliance API**

A `414` response from the Claude for Government Compliance API is returned when the request URL is over 8 KiB or has more than 256 query parameters. Repeated filters add to both measures. When `actor_ids[]`, the filter that restricts events to listed actors, is the only repeated filter in the request, send at most 135 values.